**A sign-in page that won't load from the train**

On his commute, a developer for a regional newspaper tries to connect the newsroom's archive-search MCP server, which Claude Enterprise reaches through an MCP tunnel. His personal tablet never loads the login page, which lives on the office network.

The tablet is the wrong test device. In an OAuth sign-in, the member's browser calls the authorization endpoint, the authorization server's sign-in URL, such as `https://sso.example.corp/authorize`. That endpoint must be public or on a corporate network that the device is on. Routing the page through the tunnel won't help, because a tunnel hostname accepts connections only from Claude and a browser can't load it.

He repeats the test on a laptop on the newspaper's corporate network, where the authorization endpoint is reachable, and connects the connector from his own connector settings in claude.ai.